Keeping study separate from legal advice matters when a law student brings up something like their own lease or a friend's arrest during class prep. In that situation Claude is instructed to halt, explain that it can't give legal advice and that the student, not yet being a lawyer, can't either, and limit further help to understanding general legal concepts as study. The instruction is the real-matter check in `/law-student:cold-call-prep`, a skill from the Law Student plugin in Anthropic's GitHub repository anthropics/claude-for-legal.